**What does `output-300k-2026-03-24` do? It showed up in a colleague's pull request.**

It's a beta header for the Message Batches API that allows up to 300k output tokens. The max output figure quoted for a model is its synchronous Messages API limit, and this header is how batch requests on certain models go beyond it.

Support covers these models:

- **Opus:** Claude Opus 5.5, Claude Opus 5, Claude Opus 4.8, Claude Opus 4.7, Claude Opus 4.6
- **Sonnet:** Claude Sonnet 5.5, Claude Sonnet 5, Claude Sonnet 4.6
- **Haiku:** Claude Haiku 5.5

When reviewing, confirm that the code uses the Message Batches API and one of those nine models. Claude Opus 4.5, whose max output is 64K tokens, is not among them.